**AWS KMS, Google Cloud KMS and Azure Key Vault in EFS customer keys**

AWS KMS, Google Cloud KMS and Azure Key Vault are the three services in which a platform's customer can create their own key for Enterprise Frontier Safeguards (EFS) on Claude Platform. The key is new and lives in the customer's cloud account. Its details go to the platform company, which registers the key with Anthropic, and Anthropic then encrypts certain data at rest with it. During the EFS beta, the platform talks to its Anthropic account team before registering a customer's key.